The Crustdata plugin for Claude, which provides people search and contact enrichment for prospecting and recruiting, includes five tools for people search. Each name begins with the prefix `crustdata_people_search_`, followed by a different ending. The Claude marketplace listing gives their full names as follows:

- `crustdata_people_search_db_v2`
- `crustdata_people_search_live_v2`
- `crustdata_people_search_semantic`
- `crustdata_people_search_researchers`
- `crustdata_people_search_developers`